**Saying which fields are mandatory**

Lena makes flashcards for a math tutoring site. Each card needs a number, while the explanation is nice to have. So far she has spelled this out in a long prompt paragraph that she keeps rewording.

With structured outputs in the Anthropic Ruby SDK, which constrain Claude's reply to a JSON schema, those rules live in a class that inherits from `Anthropic::BaseModel`. Fields are declared with `required` or `optional`, followed by a name and a type. A field's description goes in the `doc:` keyword, and a description of the whole class is a `doc` call in the class body:

```ruby
class FamousNumber < Anthropic::BaseModel
  doc "a famous number"

  required :value, Float
  optional :reason, String, doc: "why is this number mathematically significant?"
end
```

Here `value` is a mandatory `Float` and `reason` is an optional `String`. Lena passes the class in her request as `output_config: {format: FamousNumber}`.